Streaming thinking summaries runs on seven version 5 models across the Opus, Sonnet and Haiku lines. This Claude API feature streams a summary of Claude's thinking before the answer. The Opus IDs are `claude-opus-5-6`, `claude-opus-5-5` and `claude-opus-5`. The Sonnet IDs are `claude-sonnet-5-6`, `claude-sonnet-5-5` and `claude-sonnet-5`, and the Haiku ID is `claude-haiku-5-5`. On Claude Opus 5.6 and Claude Sonnet 5.6, the summary arrives after the reasoning ends.